**When Files and Skills became generally available for PHP developers**

A PHP developer checking when Anthropic's Files and Skills APIs reached general availability (GA) in the SDK is looking for the release of 2026-08-20. Computer use and browser use toolsets arrived on the same day, and so did the ability to configure tools in Claude Managed Agents toolsets. All of these changes shipped together as version 0.43.0 of `anthropics/anthropic-sdk-php`, the Anthropic PHP SDK.